A 404 from the Compliance API's Security posture endpoint can reach a Claude Enterprise organization that has Security posture available and a parent organization with the Compliance API enabled. For some organizations this happens with all those conditions met and the page still on. The other known cause is that the page was switched off for that organization. Using a parent organization's key does not get around it. The error continues until the Security posture page in claude.ai Organization settings is turned on.